Tool use examples, held in a tool's `input_examples`, keep working under deferred loading in the Claude API. Deferred loading means a tool marked `defer_loading: true` enters Claude's context only when found through the tool search tool. At the moment of discovery, the API expands the tool's definition and its `input_examples` together. A developer can use both features on the same tool, with no separate step to deliver the examples.